**Q: How should I structure the single route that receives all my Zoom Team Chat bot's webhooks?**

A: The basic pattern in the Team Chat webhook guide of the Zoom plugin (a partner-built Claude plugin in anthropics/knowledge-work-plugins) is an `app.post('/webhook', ...)` route with three steps: verify the signature, extract `event` and `payload` from `req.body`, then `switch` on the event. Condensed, without its default case and error handling:

```javascript
app.post('/webhook', (req, res) => {
  verifyZoomWebhookSignature(req);
  const { event, payload } = req.body;
  switch (event) {
    case 'endpoint.url_validation':
      return handleUrlValidation(req, res);
    case 'bot_installed':
      return handleBotInstalled(payload, res);
    case 'bot_notification':
      return handleBotNotification(payload, res);
    case 'interactive_message_actions':
      return handleButtonClick(payload, res);
    case 'app_deauthorized':
      return handleBotUninstalled(payload, res);
  }
});
```

Here `verifyZoomWebhookSignature` is the guide's HMAC-SHA256 signature check, and each `handle...` function processes one event type.